**Renamed Claude Desktop keys and where their old names appear**

Six Claude Desktop configuration keys have been renamed, and four of them appear in a bootstrap schema, which defines the JSON that an organization's bootstrap server returns for each user. From release 19.28495.0 onward, the app also accepts the newer names for those four. The remaining two concern endpoint detection and response (EDR) and are absent from both bootstrap schemas. The earlier spellings, `coworkVmIpv6Enabled`, `coworkVmDiskSizeGB`, `coworkSessionRetentionDays` and `coworkEgressAllowedHosts`, are the ones listed in the flat v1 schema, `bootstrap-config-v1.schema.json`.